Friday afternoon, the developer of a wedding-seating planner schedules fifteen minutes to move to Claude Opus 5.6: edit one environment variable, redeploy, go home. Every Messages API call in the planner succeeds on the current model, so the change looks safe.

Success on the current model doesn't guarantee success on the new one. When only the model ID changes to `claude-opus-5-6`, requests that work today can come back as 400 errors. The developer should read each request against the rules of Claude Opus 5.6 before deploying. Among them: `thinking` is omitted or has the type `"adaptive"`, the `tool_choice` type is `auto` or `none`, `temperature`, `top_p` and `top_k` are left out, and `messages` doesn't end with a prefilled assistant turn. The model's data retention requirement must also be met. Which rules require edits depends on the model the planner starts from.